`organization_id` is an optional string query parameter on the Download Plugin Version Archive endpoint of the Claude Enterprise Plugins API. With a `read:org_audit` or `read:compliance_org_data` key created for all of a parent's linked organizations, it selects a child organization to read. Its value is either the organization's UUID or its ID prefixed `org_`, and anything else returns a 400. A 404 comes back if the organization is not a child of the key's parent or if the Plugins API is not available there.